**Q: I edited `hooks/hooks.json` while Claude Code was open, and I figured it would pick up the change right away. It does reload live, right?**

No. According to the hook-development skill in the plugin-dev plugin, Claude Code loads hooks when a session starts, and they cannot be hot-swapped. The skill spells out what that means in the middle of a session:

- Editing `hooks/hooks.json` won't affect the current session.
- Newly added hook scripts won't be recognized.
- Changed hook commands or prompts won't update.

Changes to hook configuration require a restart. Exit Claude Code and run `claude` again, and the new session loads your edited hooks.